To show both good and bad brand writing in full, guidelines generated by Tribe AI's Brand Voice plugin for Claude Cowork include two kinds of annotated samples. On-brand samples carry a note explaining why they fit the brand. Off-brand samples carry a note explaining what is wrong and how to correct it. Each sample of either kind must be attributed to where it came from, a rule set in the guideline template's usage notes. The template labels the two groups "Excellent Examples" and "Examples to Avoid", and places both under the heading "Content Examples".